# A Zoom RTMS connection in order, from signaling reply to shutdown

RTMS delivers media from a Zoom meeting, webinar or Video SDK session to a backend over two WebSockets, one for signaling and one for media. The RTMS lifecycle guide in the partner-built Zoom plugin (in the anthropics/knowledge-work-plugins repository) lays out the following sequence once the signaling handshake has been sent.

1. **Signaling replies.** A message with `msg_type: 2` arrives on the signaling socket. When its `status_code` is 0, the client reads the media server address from `msg.media_server.server_urls.all` and connects to it. Any other code is a failed handshake.
2. **The media socket opens.** The client sends the media handshake, `msg_type: 3`, as the socket opens. Its fields are `protocol_version: 1`, `meeting_uuid`, `rtms_stream_id`, `signature`, `media_type`, `payload_encryption` (false in the guide's example) and `media_params`. For Video SDK, the `meeting_uuid` field holds the `session_id`.
3. **The client declares itself ready.** After the media socket returns `msg_type: 4` with `status_code === 0`, the client sends Client Ready, `msg_type: 7`, with the `rtms_stream_id`. This message goes out on the signaling socket, even though the success reply came from the media socket.
4. **Data flows.** Media messages come in on the media socket: 14 is audio, 15 is video, 16 is screen share, 17 is transcript and 18 is chat.
5. **The session ends.** Zoom sends `meeting.rtms_stopped`, `webinar.rtms_stopped` or `session.rtms_stopped` as a webhook. The handler returns HTTP 200 before doing anything else, then looks up both connections by `rtms_stream_id`, closes them and removes them from its tracking maps.